**Provenance and review in Claude Science**

Claude Science is an Anthropic product, in public beta, that Anthropic presents as a research partner for rigorous science. It runs analyses, searches databases and traces every step from data wrangling to publication. The product is not a new model. It runs on the Claude models already included in a user's plan, and it adds scientific skills and tools along with connections to databases and computing resources.

Provenance is the record of how a result was made. The artifacts that a researcher creates in Claude Science, such as figures, tables and notebooks, include the exact code behind them and the environment in which that code ran. This record is designed to let anyone on the team reproduce, edit or defend a result months later.

The link between a figure and its code also supports revision. A user can annotate a figure to ask a question or to request edits, and the agent reads the code that produced the figure and edits it directly. Results can be written up alongside the analysis that produced them, with rendered Markdown and LaTeX previews. Proteins, alignments, genomic tracks, chemical structures and PDFs open in their native form, and no extra installation is required.

A background reviewer adds a check on the work. Before the user sees results, it can look for claims that it cannot trace to evidence and flag what it finds. Anthropic names three kinds of problem that the reviewer flags: incorrect citations, untraceable numbers, and figures that do not match their underlying code.